A website open in your browser, or another process on the same machine, can reach any piece of local Model Context Protocol (MCP) plumbing that listens on a port. That covers locally hosted HTTP servers, development tools and bridges to remote servers. Protecting them takes real authentication, origin validation, and quick updates whenever an advisory is published. The measure that does not stand in for authentication is binding the listener to 127.0.0.1.